**Fallback credit: a short glossary**

These terms describe fallback credit, a beta feature of Claude Platform that uses the `fallback-credit-2026-07-01` beta header.

**Supported model.** Ten models support the feature. By generation, they are claude-fable-5 and claude-opus-5; claude-fable-5-1 and claude-mythos-5-1; claude-fable-5-2 and claude-mythos-5-2; claude-opus-5-5 and claude-sonnet-5-5; and claude-opus-5-6 and claude-sonnet-5-6.

**Token.** A value that can come with a refusal and that is sent on the retry to a fallback model. It can be `null`, and the usual reason is that the refused request read nothing from the cache. A refusal without a token is still retried, just without one.

**Retry form.** One of two ways to present the token. The first repeats the original request body. The second continues the partial response by appending the assistant content from the refusal. When server tools ran before the refusal, the API asks for the second form:

```text
fallback_credit_token: this token must be redeemed by continuing the partial response (append the assistant content from the refusal)
```

**Redemption window.** The 5 minutes in which a token can be used. A later attempt returns `fallback_credit_token: has expired; retry without it`, and the only remaining option is a retry with no token.

**Status.** The value of `usage.fallback_credit.status` on a retry that succeeded. It is the field to read when the cache was still billed as a write.

**`not_applied`.** The status of a retry that got no credit. The accompanying `reason` names the check that failed. A corrected retry sent inside the redemption window can often still redeem.

**`redeemed`.** The status of a retry that got its credit. The credit extends only to the part that the first model read from its cache, so a cache write can still appear on the bill.